**What format does Nimble return? I've built a few agent pipelines and I'm tired of cleaning up walls of scraped text.**

Structured JSON, by Nimble's own account. Nimble is a web search and extraction connector in the Claude marketplace, and its listing there states: "Each query is routed to the right sources and returned as structured JSON instead of noisy text." That sentence makes two claims. The first is about sourcing: Nimble says it directs each query to the appropriate sources. The second is about output: results come back as JSON with a structure, which the listing contrasts with the kind of noisy text you are describing.